`client.beta.files.list`, given a session ID as `scope_id` and the beta flag `"managed-agents-2026-04-01"` in `betas`, returns the files associated with that Claude Managed Agents session in its `data` array. Files you mounted into the session appear there next to the agent's outputs. TypeScript code should therefore test `f.downloadable` and skip false entries before it attempts a download.

```typescript
const files = await client.beta.files.list({
  scope_id: session.id,
  betas: ["managed-agents-2026-04-01"],
});
for (const f of files.data) {
  if (!f.downloadable) continue;
  console.log(f.id, f.filename);
}
```